**Worked example: reviewing a rollout plan for staff EFS**

A software company serves Claude to its customers and offers them Enterprise Frontier Safeguards (EFS, in beta). Its engineers will use Claude through an internal organization, a separate organization for staff use that can get EFS under the same terms and so bring employee prompts under the customers' safeguards. An admin drafts a plan, and a colleague comments on each line.

**"If we reuse the existing staff organization, open the Verification Portal with it and accept the terms."**
Remove this. Until that organization is linked, using it to open portal.anthropic.com or accept terms can block the link, and so can requesting zero data retention (ZDR) for it. Select the organization that carries customers' traffic, then follow the steps on the **Enterprise Frontier Safeguards** card under **Programs**.

**"Try the link, and undo it if it doesn't suit us."**
There is no undo, whether the organization is created or linked. Afterward, portal changes need an admin of all the linked organizations.

**"If we create a new organization, set up EFS immediately."**
When the portal says it copies ZDR, wait until Legacy ZDR is on. Setting up EFS or a customer-managed key there, or turning off Anthropic Human Review, stops the copy. After that, EFS goes in a new workspace in the internal organization.

**"Engineers start sending requests that day."**
An organization created in the portal first needs its own credits or a contract. If the company also uses US-only inference, each of that organization's workspaces should be checked for the setting beforehand.